**We use prompt caching heavily. If we turn on context editing, is the cache unaffected?**

Don't plan on that. Context editing, the Claude API feature that clears content from the context based on thresholds, affects the prompt cache. Treat the two features together when you configure them. Besides the thresholds that govern clearing, context editing has a minimum-to-clear setting, so there are two kinds of setting to review. Anthropic's Context Editing page on platform.claude.com describes the thresholds, what gets cleared, the minimum-to-clear setting, the effect on the prompt cache and the configuration. For a cache-heavy workload like yours, read the part on the cache effect before choosing values.